**Offline access when operator-only authentication is off**

**Offline access** is an app setting that Linked billing token refreshes depend on (Claude Platform OAuth, beta). If you switch it off while operator-only authentication is disabled, meaning that only a customer's own access token can bill them, refreshes stop and each customer's requests fail as their token expires. Clearing the app's default workspace has the same result, as does anything else that halts refreshes. A smaller failure follows from losing a single refresh token: that customer can't be billed until they link again.